**Why some apps are blocked by default**

Certain apps are off-limits by default, and Anthropic advises beginning with trusted apps and keeping sensitive data out of the work. The reasons it gives are that Claude can make mistakes, that threats keep evolving while safeguards are still being improved, and that the capability is less mature than Claude's coding or text interaction. This guidance concerns computer use, Claude's control of the screen in Claude Cowork and Claude Code.